**Tracking setting changes on an identity provider connection**

Renaming an identity provider connection, changing whether it is shown at sign-in, and changing whether sign-in is restricted to SCIM directory members all produce the same kind of record in the Claude Compliance API feed (GET `/v1/compliance/activities`). The `action` field tells them apart with `"renamed"`, `"shown_at_sign_in_changed"` and `"sso_restricted_to_scim_directory_members_changed"`; a fourth value is `"unspecified"`. The record identifies the connection by `idp_connection_id` and gives its post-change name in `display_name`. Its activity type is `org_idp_connection_updated`.